**Q: Ordinal connector for Claude: LinkedIn only? And can it attach media?**

It isn't limited to LinkedIn, and it does handle media. Ordinal's listing in the Claude marketplace calls the platform LinkedIn-first, but through the connector Claude can draft and schedule posts for five destinations: LinkedIn, X, Instagram, TikTok and YouTube Shorts. Images and video can be uploaded in two ways, either from a URL or from your computer. The connector's tool list includes `ordinal_create_post`, `ordinal_create_upload` and `ordinal_get_upload`.